**`token_endpoint_auth` in a returned credential**

`refresh.token_endpoint_auth` reports how the client authenticates to the OAuth token endpoint for an `mcp_oauth` credential in a Managed Agents vault (Claude API, beta). In a response it contains a single field, `type`, with one of three values:

- `"none"`: the token endpoint requires no client authentication.
- `"client_secret_basic"`: HTTP Basic authentication with client credentials.
- `"client_secret_post"`: POST body authentication with client credentials.

The `client_secret` that accompanies the last two types at creation does not appear in the response.